An auction house's lot-description writer was built around the Messages API format. Management now wants it on Amazon Bedrock, where AWS operates the stack, and the developer dreads translating every request into a different API style.

Amazon Bedrock's `bedrock-mantle` offering is the closer match, because it serves the Messages API:

```
Host: bedrock-mantle.{region}.api.aws
Path: /anthropic/v1/messages
```

The SDK client for it is `AnthropicBedrockMantle`. Authentication uses AWS IAM with SigV4 request signing or an Amazon Bedrock API key.

Beta features deserve a check before the move. The `anthropic-beta` header works on `bedrock-mantle`, but only for the beta features Amazon Bedrock supports, and feature availability follows the Amazon Bedrock release schedule. If the lot writer relies on a beta, the developer should confirm that Bedrock supports it.